**Retiring a plugin from Python and logging which one went**

To retire a plugin in a Claude Enterprise organization from Python and record its ID, pass that ID to the SDK's delete method and read it back from the result. Be sure first, because the removal cannot be reversed. The response has `"type": "plugin_deleted"`, and its `plugin_id` and `id` fields hold an identical value. The Plugins API method is `client.organization.plugins.delete`, and the key needs `write:plugins`.

```python
client = anthropic.Anthropic()

deleted_plugin = client.organization.plugins.delete("plugin_01Hq3vX8kZcN2mB7pR4tY9wL")

print(f"plugin_id: {deleted_plugin.plugin_id}")
```